**Q: I've used Claude in Slack for a while and figured a DM is a DM. Isn't a group DM just a one-to-one DM with extra people?**

Claude Tag handles the two differently, and a group DM is closer to a channel. In a group DM, Claude acts with its own service accounts, uses the connections an admin set for the workspace and the organization, and bills the work to the organization.

A one-to-one DM with a user who has connected a Claude account runs on that person's own claude.ai account instead. It uses their personal connectors and bills to their seat. Results there are attributed to the user, except pull requests, which the Claude GitHub App authors even from a one-to-one DM.